Headroom built up through heavy use of a Claude model doesn't last indefinitely. When an organization's token usage on the Claude API stays lower for a period, the level it can jump to comes back down. Some capacity always remains, because the level never drops below a starting amount, even if the model has seen no recent traffic from that organization. The limit that behaves this way is the ramp limit, the cap on how fast token usage on a model can grow.